**Which event should trigger an out-of-budget alert?**

An alert for exhausted spend caps in Claude Managed Agents (beta) should be driven by the session as a whole. Thread events can mislead: if a thread's last request finishes its turn and also carries spending over the cap, that thread's idle event says `end_turn`. The session nevertheless pauses and says so. Look for `budget_reached` in the session-level `stop_reason`, delivered on the `session.status_idle` event.